**Q: My local MCP servers stopped running in Claude Code after an update. I didn't touch my config. My company manages our org through Anthropic's Enterprise Admin Console, if that matters.**

It probably matters. Claude Code 2.1.335 (December 3, 2026) changed the behavior for organizations managed in Anthropic's Enterprise Admin Console: Claude Code began stopping local MCP (Model Context Protocol) servers when the "Allow local MCP servers" option is off.

There is one exception. A local server is not stopped if an admin's allowlist names it.

Ask your admin whether "Allow local MCP servers" is off for your organization. If it is, the servers you need would have to be named in the admin's allowlist, or the option would have to be turned on.